**Q: I assumed the Code with Claude talk on Claude and AWS was just an overview, with nothing built by the end. Is that right?**

No, at least according to its description. The 45-minute Code with Claude session "AI with Claude on AWS: From Code to Orchestration" aimed to send participants away with something running. Its stated outcome was: "You'll leave with a working, team-tuned agentic dev environment on Bedrock." In other words, the goal was a functioning agentic development environment on Amazon Bedrock, adjusted to the participant's own team. The description listed the steps along the way: standing up Claude Code in Amazon Bedrock, teaching it team conventions with CLAUDE.md, and converting everyday workflows into reusable agent skills.